An 80% interval and a point estimate are required for every cell (each configuration to be measured) in a round's proposal during a Claude cost-reduction search. Both are given twice, once for score and once for cost. When the round finishes, the measured outcomes are compared with the intervals. After misses, the optimizer shifts and widens the intervals it proposes for the following round.